A paralegal has several copies of the same policy on a shared drive and is not certain which one is final. She wants a draft fix anyway.

The policy-redraft skill in the `regulatory-legal` plugin (Anthropic's anthropics/claude-for-legal repository) has Claude confirm the version first. If she gives a file path, Claude reads it and asks: "Is this the approved version of the policy, and is it the latest? A redraft against an outdated policy creates divergence." Her answer goes in the reviewer note.

If she pastes text, Claude trusts it but flags in the reviewer note: "Policy text was pasted directly; I assumed it was the current approved version. Confirm before applying." If she provides neither, Claude asks for one and does not guess the policy text from the gap tracker or from web search.